**Our EFS bucket's lifecycle rules look different from last month. Could Anthropic have edited them?**

Not through its roles. On a customer-owned Amazon S3 bucket for Enterprise Frontier Safeguards (EFS, in beta), Anthropic's roles can't change the lifecycle rules. They can't change versioning or the bucket policy either.

The policy matters because it holds `NobodyHardDeletesSlabVersions`, the statement that denies `s3:DeleteObjectVersion` under `slab/` to every person and role. Since Anthropic's roles can't edit the policy, they can't remove that protection.

Check whether someone on your side set `ReviewExpiryDays`, the only supported way to change these rules. If a rule that expires or archives objects was added instead, the bucket fails **Test setup** and Anthropic's daily check.